One-shot Q&A without side effects is a case where tool use in the Claude API does not fit. A tool exists to run an operation that Claude requests, for instance a database query or a file write. In an exchange of one question and one reply that leaves nothing to run, a tool has no job to do. Such an interaction is served by Claude's plain text answer.